An engineer on a ski-resort snow-report service is sketching ideas in an empty scratch directory. She wants Claude to answer her next question from Anthropic's current reference material, and she does not want to rely on her phrasing to bring that material in.

She can call up the `claude-api` skill herself. This open-source Agent Skill gives Claude up-to-date reference material for the Messages API and Claude Managed Agents (beta). Typing `/claude-api` invokes it manually in any environment where the skill is installed, and three forms are accepted:

```text
/claude-api
/claude-api migrate
/claude-api how should I stream a snow summary to a web page as it is written?
```

The first line is the bare command. The second adds a subcommand, here the one for migrating to a newer Claude model. The third follows the command with ordinary prose, which suits her open-ended question.